An interior-design firm has linked its Claude organization to a mood-board annotation tool for billing. Later one of its designers logs in with her own Claude account, and the tool's developer assumes the credential from that login can charge her work to the firm.

It cannot. Claude Platform OAuth returns an access token for each connection, the record of a link to your app, and billing power depends on the kind of connection. The designer's login is a sign-in connection, and its access token can't bill anyone. The firm's link is a customer connection, and its access token can bill that firm and no other customer. Among these two tokens, only the firm's can charge the firm, and a second design firm can't be billed with it.

As a Beta Service, Claude Platform OAuth can change its endpoints, parameters, and behavior, and might not be ready for production use.